**Should `domains` in the OIDC Discovery Provider config hold my trust domain name?**

*I typed `prod.example.com` there, and `jwt_issuer` uses a different host.*

It needs the hostname from SPIRE Server's `jwt_issuer`. The `domains` list determines which host serves the OIDC discovery document and the JWKS (JSON Web Key Set, the signing keys). Anthropic fetches those to validate the JWT-SVIDs, SPIRE's signed identity tokens, that workloads present for Claude API access through Workload Identity Federation.

If `server.conf` contains this:

```text server.conf
jwt_issuer = "https://oidc-discovery.prod.example.com"
```

then the provider's configuration must list the same host:

```text oidc-discovery-provider.conf
domains = ["oidc-discovery.prod.example.com"]
```

The URL these two settings agree on is the one you register with Anthropic.